**Clean results that nobody double-checked**

A franchise chain's lease and supplier contracts pass through an agent in bulk. The developer's home-made script rechecks only the contracts that got flagged, so anything overlooked on the first pass slips through unseen.

Dynamic workflows in Claude Managed Agents (beta) can replace the script. The agent writes a workflow, a program that runs many agents in phases, and the server executes it in the background as a workflow run. Instructions in the system prompt can guide how the run divides and verifies the work:

```text
In a run, use one agent per contract. Then have a second agent review every contract, not only the ones where the first agent found something, and look for what the first agent missed. Anything that fails the review gets redone and reviewed again.
```

The second pass adds agents, and every agent in a run uses tokens. Workflows come with the `multiagent_20261001` type, unavailable on Amazon Bedrock.